An antiques auction house drafts lot descriptions with Claude from a self-managed kubeadm cluster. The engineer wants Anthropic to accept only tokens that were issued for the Claude API and to turn away the general-purpose ones that the cluster gives every pod.

Workload Identity Federation (WIF) handles this with an audience, the `aud` claim in the pod's service account token. It takes one value in two places. The federation rule, which defines the tokens that can be exchanged, should always require `audience`:

```json
"match": {
  "subject_prefix": "system:serviceaccount:auctions:lot-writer",
  "audience": "https://api.anthropic.com"
}
```

The pod's projection must carry the identical value:

```yaml
- serviceAccountToken:
    audience: https://api.anthropic.com
    expirationSeconds: 600
    path: token
```

With both set, Anthropic rejects the cluster's default-audience tokens. A rule that leaves `audience` out would match those tokens as well.